"How do I word the block that makes Terraform let go of our incidents channel but leave it running?" asks an engineer at an online game studio. The channel was declared as `resource "anthropic_beta_claude_tag_slack_channel" "incidents"` with Anthropic's Terraform provider, which calls the Claude Tag API to control how Claude behaves in Slack. That API is in beta and open only to Claude Enterprise organizations.

The block to write is `removed`, and it takes the place of the resource block:

```hcl
removed {
  from = anthropic_beta_claude_tag_slack_channel.incidents

  lifecycle {
    destroy = false
  }
}
```

Two parts matter. `from` holds the address of the former resource, which is its type and its name joined by a dot. `destroy = false` sits inside `lifecycle` and keeps the channel in Claude Tag. Running `terraform apply` completes the release.